`model` in the example response of Get Agent (Amazon Bedrock), the beta Claude API endpoint that retrieves a Managed Agents agent, is an object with four members: `id`, `effort`, `inference_geo` and `speed`. The example sets the `id` to `us.anthropic.claude-sonnet-5-5`, the effort type to `low` and the speed to `standard`.

```json
"model": {
  "id": "us.anthropic.claude-sonnet-5-5",
  "effort": {
    "type": "low"
  },
  "inference_geo": "inference_geo",
  "speed": "standard"
}
```